**Questions and answers: the rows with no project in Claude usage and cost reports**

These answers cover requests with `group_by[]=claude_project_id` in Claude's usage and cost analytics API, a beta feature that uses the header `analytics-usage-cost-2026-08-24`.

*Why does any usage lack a project?*
It had none at the moment it occurred. That happens in some sessions, such as a Cowork session started on claude.ai or a chat in Chat and Cowork unified, which brings Cowork's features into claude.ai chat. It also happens when a session is added to a project partway through, because the earlier usage predates the assignment.

*Can usage that had a project from the start be reassigned?*
No. Usage assigned to a project when it occurs remains in that project.

*A session gets added to a project in February 2027. Does its January 2027 usage follow it?*
It doesn't. Unassigned usage from December 15, 2026 (UTC) onward stays in the rows with no project.

*What about unassigned usage from before December 15, 2026?*
It can appear under whichever project its session had when the data was last calculated. This is possible only when that project's ID begins with `claude_proj_`. In every other case the usage sits in the rows with no project.

*Is the split by project for an earlier month final?*
Not necessarily, because a past month's split can be calculated again. Unassigned usage from before the cutoff can then go three ways: into a project for the first time, from one project into another, or into the rows with no project.

*Which tag value does moved usage carry?*
It takes the value that its new project had when the usage occurred. If the project's `cost_code` was `CC-4410` at that time and was changed afterward, the moved usage reports under `CC-4410`.